**We'd like people to try our in-meeting Zoom app before they've signed in or authorized anything. What does Zoom call that, and what do I need?**

The feature is Guest Mode. For guest or anonymous access in a Zoom App, the zoom-apps-sdk skill in the Zoom plugin (anthropics/knowledge-work-plugins) points to Guest Mode, which has three authorization states, together with the `promptAuthorize` flow from In-Client OAuth. In-Client OAuth is authorization that keeps the user in Zoom with no browser redirect. The skill's reading order is `examples/guest-mode.md` first, which covers the path from unauthenticated to authorized, and then `examples/in-client-oauth.md` for `promptAuthorize`.